"Why does this one call have an extra header with a date in it?" asks a contractor who has inherited a knitting-pattern generator. The call asks Claude Opus 5 on the Claude API for row-by-row sweater instructions, which often need more than one request to finish.

The line in question is a beta header:

```
anthropic-beta: resumption-2026-10-08
```

On Claude Platform, beta headers give access to experimental features and new model capabilities before those become part of the standard API. This value is the one that Resumable Messages require. That beta feature lets the API pause a long turn, return a resumption token, and continue the same turn when the client sends the complete blocks back with the token. Because Resumable Messages are still in beta, the contractor leaves the header in place.